So far only one service is up. The maintainer of a chess-coaching site brought the server back alone after swapping in an older database, fixed the records from a second terminal, and now wants the rest running.

For a Docker Compose restore of self-hosted Claude Managed Agents, he first starts any workers that he stopped. Then he returns to the first terminal and starts the remainder of the stack, which brings back the sandboxes:

```bash
docker compose up --build -d
```

The terminal matters. In the second one, where his client points at the server, `docker compose` would pass the client's variables to the server.

Running this command permanently deletes the `/workspace` files of sessions created since the backup, and turning idle cleanup off doesn't change that. Any lesson files that he wants from those sessions have to be copied beforehand.